**When the LLM judge marked an answer incorrect**

The LLM judge, the model grading generated answers against reference answers in the Claude Cookbook's Retrieval Augmented Generation guide (published July 2, 2024, for older models), was Claude 3.5 Sonnet in the recorded end-to-end evaluation. It marked an answer incorrect when a critical item from the reference was omitted. An answer that named Canada and Europe but left out the United States, one of three regions, failed for that reason. It also rejected an answer that described real Claude capabilities when those were different from the capabilities the reference answer named.